An organization that wants Claude Desktop to send its model inference through Claude Platform on AWS begins with one setting. This choice is open when the organization runs Claude Desktop on third-party (3P), the mode with an organization-configured provider, from version 19.9903.0 onward. The setting that names the provider is `inferenceProvider`, and the value for Claude Platform on AWS is `anthropicAws`.